**Is it true that Claude Enterprise admins can now get cost numbers out of an API?**

Yes. On May 7, 2026, Anthropic announced that the Claude Enterprise Analytics API now reports both token usage and cost in US dollars. The data comes through four new endpoints, which were released in public beta. The announcement was addressed to admins of Claude Enterprise organizations on consumption plans, who can pull usage and spend figures for their organization programmatically. As of that date, the four endpoints carried the beta label, so they were not described as generally available.